Months of tweaks have left Claude's setup in a tile manufacturer's glaze-testing Slack channel in a tangle. The lab wants a clean slate for the settings, but what Claude remembers about past firings is still useful. A second channel, for a discontinued kiln line, has been retired.

Claude Tag handles the two cases differently. The glaze channel needs a channel reset, which clears a channel's settings and keeps its sessions and its memory (what Claude keeps about the channel between sessions). The kiln channel suits channel removal, which is meant for a retired channel that used Claude or for one whose sessions or memory nobody needs anymore.

Removal can't be undone, so applying it to the glaze channel would destroy that memory permanently. The Claude Tag API, which offers removal programmatically, is in beta and limited to Claude Enterprise organizations.